**Sending email and managing templates from Claude**

Someone who wants Claude to send emails and look after email templates through the Mailtrap.io platform can find a plugin for that purpose in the Claude marketplace. It is listed on claude.com under the name Mailtrap, at https://claude.com/marketplace/plugins/mailtrap, and those two jobs, sending and template management, are the ones that its tagline names.